Marketing has sent over a refreshed logo for a running-club app, and the developer assumes she can upload it as a draft and release it later. There is no such pause on a live app.

In Sign in with Claude, which is in beta, certain edits to a live OAuth app save immediately and return it to Anthropic's review. These are a new name, logo or homepage, and a new redirect URI unless the domain rules exempt it. Adding a URI on `localhost`, for instance, starts no review.

While the review runs, club members can usually still sign in. They will see the homepage's hostname where the app's name and logo normally appear, so she may want to warn them. A homepage edit that alters the hostname is stricter: it limits sign-in to test users until Anthropic approves it.